**Do I have to build my own retry loop around Message Batches for the case where Anthropic loses contact with our encryption key?**

No. When requests fail because Anthropic can't reach your customer-managed encryption key (CMEK), the Message Batches API retries them for you. It continues until one of two things happens: your key becomes available, or the batch expires. A key outage that outlasts the batch therefore ends the retries. Direct calls to Claude's Messages API are different. They return a 503 error with the code `cmek_key_unreachable`, and retrying them is up to your code.